**Installing Claude Code plugins through an `npm` wrapper or an older npm**

Staying in the same folder and passing on `NODE_OPTIONS` are the two things that a wrapper around `npm` has to do for Claude Code plugins that come from npm. Both were stated in the 2.1.354 release notes of December 21, 2026. That release also set a minimum version for such plugins, which is npm 7.